**Why a guard hook should not swallow its exceptions**

A guard callback that handles its own error and answers with `{}` looks like a callback with no opinion to the Claude Agent SDK, so no failure is counted and the action isn't blocked. An error that escapes the callback does count. Leave the guard's errors uncaught so that the matcher's `onFailure: "block"` can apply, an option available from TypeScript Agent SDK v0.3.317 and, as `on_failure="block"`, from Python Agent SDK v0.2.177.

```typescript
// runChecks is your own function; its errors propagate
const checkPolicy: HookCallback = async (input, toolUseID, { signal }) => {
  return runChecks(input);
};
```